Halfway down the reusable instructions that Claude drafted for a solar-panel installer's sales pipeline tool sits a full paragraph defining "win rate." The developer wonders whether leaving it in does any harm.

The draft is an Agent Skill on Claude Platform, and once Claude loads its `SKILL.md` file, every token competes with conversation history and other context. For that reason the authoring process includes a review for conciseness. After Claude A (the instance that helps write the Skill) delivers a draft, the developer checks it for unnecessary explanations of things Claude already knows and asks for them to be cut:

```text
Remove the explanation about what win rate means - Claude already knows that.
```

What stays is the context that Claude lacks, such as the installer's own field definitions and filtering rules.